**Go/no-go checklist before committing to Enterprise Frontier Safeguards**

Use this list for Enterprise Frontier Safeguards (EFS) on Claude Platform on AWS. Some setup choices can't be undone, so answer yes to each item before work starts.

**Terms and prerequisites**
- We know EFS is in beta and comes under our agreement with Anthropic, such as the Internal use only terms, the Commercial Terms of Service and the Service Specific Terms.
- We will have the Claude Console Admin role, EFS access for the organization, and IAM permissions for our IAM principal.
- We've scheduled all three parts: add buckets and keys, turn on EFS for a workspace, check the setup.

**Getting access**
- We accept that access turns on the Compliance API for the organization.
- We know access alone leaves every workspace without EFS until an Organization Admin turns it on.
- We know that only our Anthropic account team can help remove that access.

**Storage and key**
- We understand that we can change our bucket or stop using it, and that stopping takes the workspace off EFS.
- We've decided on a customer-managed key, knowing it is the one optional step, is permanent once attached, and turns off some features.
- We accept that either the key or customer-owned storage can permanently turn on Access Transparency, which records Anthropic personnel access to the data it covers.

**Health data**
- No protected health information (PHI) will reach the EFS workspace, as EFS is neither HIPAA-eligible nor covered by a Business Associate Agreement (BAA).
- Any PHI workload belongs in a separate organization with HIPAA readiness on. We know that this needs a BAA with Anthropic, which rules out EFS on two other platforms.